Passing `confirm` to the constructor of the browser toolset (beta, Anthropic's Python and TypeScript SDKs) installs an approval step for Claude's browser actions. The SDK invokes the callable ahead of each call that is about to execute, whichever member (action) Claude chose. Your code can decide by itself or put the question to a person. When `confirm` is left out, nothing is asked and calls simply run, although enabling `javascript_exec` or `file_upload` without it raises a configuration error at construction.